**Tokens spent while you are not using Claude Code**

Leaving a Claude Code session alone does not guarantee that token use stops, because some features can run in the background during idle time. If you want to prevent that spending, two features to look at are idle compaction and session recap. Both can consume tokens when you are inactive, and either one can be switched off.